**`--add-dir`, `/add-dir`, and publishing artifacts from outside files**

`--add-dir` at launch and `/add-dir` during a session both add a folder as a working directory in Claude Code, which lets Claude read files there without your approval. This matters for artifacts, the live pages published to claude.ai. Outside `bypassPermissions` mode, when Claude publishes from a file it can't read without your approval, Claude Code asks before publishing or refuses the file, and auto mode uses the classifier's review. An allow rule for the `Artifact` tool doesn't count as approval.